**A rollback that succeeds but loses reasoning**

During a staged rollout, a team sends some in-progress conversations back from Claude Mythos 5.2 to the previous version. No error appears, yet the newer model's thinking blocks are gone: the Claude API removed them because the older model is unable to read them. Conversations going the other way, from old to new, retain their reasoning. The version that cannot read its successor's blocks is Claude Mythos 5.1.